A small company selling a product-description writer for online shops linked its own organization to its app for trial runs. Those runs worked for weeks. Right after the team published the app, the same requests began failing with `linked_billing_required`.

The app uses Linked billing, a beta feature of Claude Platform OAuth in which organizations link to an app and pay for requests billed to them. Anthropic has limited this company's organization to billing customers. Under that limit, a link to the organization that owns the app works only while the app's status is **Testing**, which means it hasn't been published. Once the app is published, requests billed through that link get `linked_billing_required`.

A team under this limit should finish any trial runs that depend on linking its own organization before it publishes.